**To save connections, I'd like to watch for `span.model_request_start` in Claude Managed Agents and only then open a preview stream. Will that work?**

It won't work for the request you just saw start. A stream connection opened after a model request has begun receives no live-preview deltas for that in-flight event, even when it opts in correctly with `event_deltas[]`. Live previews are the `event_start` and `event_delta` events that carry assistant text during generation, and on a normal turn they follow `span.model_request_start`, so by the time you react to that event your new connection is already late. You would see the text only as the buffered `agent.message`, emitted once the request finishes. To render a reply incrementally, have the opted-in stream open before the model request starts, which means opening it before you send the message.